**Is it right that someone at Blank Metal said a healthcare AI model has to stay in bounds and know when to escalate?**

Yes, that was Jason Dehler, Healthcare practice lead at Blank Metal, the AI-native engineering firm that built the Wonda AI coach with Wondr Health. His words about the project were: "You need a model you can trust to stay in bounds, respond with clinical accuracy, and escalate appropriately if something goes wrong." The statement sets three requirements: keeping within limits, being clinically accurate, and escalating when there is a problem. Wonda, which onboards participants in Wondr's weight management program, is powered by Claude through Amazon Bedrock.